`CLAUDE_CODE_AUTO_BACKGROUND_TIMEOUT_MS` is a Claude Code environment variable that holds a number of milliseconds. Once a foreground Bash or PowerShell command in the main conversation has run that long, it moves to the background, provided that moment comes sooner than the command's timeout. The variable is unset by default, and its minimum is `2000`. This example uses 30 seconds:

```bash
export CLAUDE_CODE_AUTO_BACKGROUND_TIMEOUT_MS=30000
claude
```